Hoping to reuse an identity token that was issued for an internal search service, the developer of a used-camera marketplace deletes the line that names the intended recipient from the Claude access configuration. The assumption is that no line means no check.

The check stays on. In Workload Identity Federation, a federation rule matches the JWT-SVID, the short-lived token from Idira Secure Workload Access (SWA), before it is exchanged for an Anthropic access token. A rule that leaves `audience` out still checks for `https://api.anthropic.com`. This match block therefore tests the audience even though it doesn't mention one:

```json
"match": {
  "subject_prefix": "spiffe://prod.example.com/k8s-nodegroup/ns/my-namespace/sa/my-service-account"
}
```

The workload needs a JWT-SVID requested for Anthropic: `jwt_audience = "https://api.anthropic.com"` in spiffe-helper's `helper.conf`, or the same value in a token provider. That token should list only this audience, since another listed service could present it to Anthropic.